**Q: I like to keep a copy of everything I send out. When the job-post-builder skill sets up the DocuSign recipients, who goes on the envelope, and can I be included?**

You can. In the DocuSign flow of job-post-builder, a skill in Anthropic's Small Business plugin, Claude is told to add the candidate in the Recipients area with the role "Signer". If the candidate's name and email have not already been provided, Claude is to ask you for them. The sender is added as a CC recipient if the user wants a copy, and the skill tells Claude to ask when it is unsure whether you do.